A product manager who codes on weekends wants to see what the company-briefing agent does when it works alone, with no helper agents. She remembers something like that from Stage 1 of the guided demo in Anthropic's agent-sdk-workshop repository, and she wants to recreate it by hand.

The `00-warmup` breakout gets there in two edits, and they come in order. Its starting config has tools, subagents and memory all on, like Stage 3. She first removes `"memory"` from `TOOL_CATEGORIES`, the list of tool categories, which is meant to give Stage 2 behavior. The next step is to empty out `SUBAGENTS`, the list of sub-agents the agent is assembled with, and re-run:

```bash
./workshop breakout 00-warmup
```

With memory already removed and `SUBAGENTS` empty, the run is meant to reproduce the guided demo's Stage 1 behavior.